**Worked example: reviewing a newsletter with Claude for Financial Advisors**

Suppose an advisor has drafted a client newsletter that quotes a testimonial and wants it reviewed. In the Claude for Financial Advisors plugin for Claude Cowork, one skill and two helper components are relevant.

**The skill.** The compliance skill writes or reviews client-facing messages and materials to the SEC rules that govern investment advisers. Newsletters are in scope, along with emails, letters, social posts, website copy, presentations, reports and proposals.

**The content check.** The compliance-scan helper takes one piece of client-facing content, here the newsletter. It scans that piece against the Marketing Rule's seven general prohibitions and against specific content rules, among them those for performance, testimonials, third-party ratings and promissory language.

**The fact check.** A testimonial raises the question of who its author is to the firm. The compliance-lookup helper answers questions of that kind on behalf of the compliance skill, checking one thing against one connected system. For the newsletter, that means the author's client status, relationships and conflicts.

**The advisor's part.** Claude's role in this plugin is to gather, organize, summarize, compare and present information. Judgment, the recommendation and the advice stay with the advisor. Should the work lead to a write back to an external system, the advisor approves it, and the plugin holds no client data of its own. The plugin is meant for financial professional use only, and it is not investment, legal, or tax advice.